The same few lines of Python print a Claude Platform organization's ID and name whether the credential is an Admin API key or an access token. Anthropic's default Python client picks up the key from `ANTHROPIC_API_KEY` or the token from `ANTHROPIC_AUTH_TOKEN`, so only the environment differs:

```python
client = anthropic.Anthropic()

organization = client.organization.retrieve()

print(f"name: {organization.name}")
print(f"id: {organization.id}")
```

The `id` and `name` fields come from the Admin API's organization info endpoint, which `client.organization.retrieve()` calls.